**I'm used to thinking of API calls as fire-and-forget. Does Managed Agents keep anything afterward, and how does that square with zero data retention?**

It does keep data. In Claude Managed Agents (beta), sessions are stateful resources, and a session's transcript persists until you delete it. Removing a transcript is an action you have to take yourself.

On zero data retention (ZDR), Managed Agents is not eligible. There is exactly one exception: self-hosted Managed Agents under Legacy ZDR. Both parts of that condition matter, so being self-hosted and being under Legacy ZDR must apply together. In every other case, treat the feature as not ZDR-eligible. The status applies to the `/v1/agents`, `/v1/sessions` and `/v1/environments` endpoints.